# Cross-document questions with a LlamaIndex ReAct agent

A question that spans two documents cannot be settled by a query engine that indexes only one of them. The Claude Cookbook's LlamaIndex ReAct agent tutorial (published March 2, 2024, written in Python and configured with Claude Opus 5.5) handles this case with a ReAct agent, an agent that reasons, calls a tool, reads the result and repeats. Each 2021 10-K filing has its own retrieval engine, exposed to the agent as a `QueryEngineTool`. One is named `lyft_10k` and the other `uber_10k`.

The tutorial's test is the request "Compare and contrast the revenue growth of Uber and Lyft in 2021, then give an analysis". In the recorded run, the agent consulted `lyft_10k` first and `uber_10k` second:

```
Action: lyft_10k
Action Input: {"input": "What was Lyft's revenue growth in dollars and percentage in 2021 compared to 2020?"}
```

```
Action: uber_10k
Action Input: {"input": "What was Uber's revenue growth in dollars and percentage in 2021 compared to 2020?"}
```

Two features of these calls deserve attention. The first is their shape. A QueryEngine tool was invoked with a lone `input` key that held a plain-text question, in line with the tool descriptions, which say "Use a detailed plain text question as input to the tool."

The second is their content. Neither engine saw the user's sentence. The agent split the comparison into sub-questions of its own, one per tool, and requested the same measures from each: dollars and percentage, 2021 against 2020.

After the second result arrived, the agent noted that it could now compare the figures. Its answer stated both companies' growth, compared them in dollar and percentage terms, and added an analysis of likely reasons for the difference.